UV-Vis measurements stored in the Allotrope Simple Model (ASM), a JSON-based standard for laboratory instrument data, record `wavelength` in nm and `pathlength` in cm. Their `transmittance` is a percentage, their `absorbance` has no dimension, and `concentration` comes with its units. These key fields belong to the spectrophotometry schema, which the instrument-data-to-allotrope skill in Anthropic's bio-research plugin identifies as `spectrophotometry/REC/2024/06/spectrophotometry.schema.json`.